**New to Claude Code's fullscreen mode. What keys move me around a long conversation?**

In fullscreen rendering, a research-preview mode of the Claude Code CLI, scrolling is handled by Claude Code itself, because the conversation sits in the terminal's alternate screen buffer and not in its scrollback. `PgUp` and `PgDn` move the view up or down by half a screen. `Ctrl+Home` takes you to the very beginning of the conversation. `Ctrl+End` goes to the latest message and turns auto-follow back on, so the view tracks new output again. Turning the mouse wheel moves a few lines at a time.

On a Mac keyboard, `Ctrl+End` doesn't reach Claude Code, so click the `Jump to bottom` button or wheel down to the bottom.